A teacher has published a repository that holds only skills and has no plugin manifest file. She lists it in a marketplace and wonders whether the check will reject it for the missing file, or add something to her repository.

Step 30 of the `validate-plugins` GitHub action in `anthropics/claude-plugins-community` validates external plugins, and it handles this case when the entry is `strict:false` (skills-only) and has no `plugin.json`. Before validating, it writes a synthesized minimal manifest into the isolated clone directory, using the system tool `jq -n`. This mirrors how the marketplace loads such entries, and the synthesized manifest is what gets validated. Nothing from the cloned repo is read or run to produce it, and the clone directory is discarded after validation. Her entry must set `strict` to `false` explicitly, since an absent or null value is treated as strict.